Setting an explicit height on the container, for example `height: 100vh`, is the fix for a Zoom video interface that shows up blank or cut off. A container without any height is the common cause of that symptom, and flex layouts often produce such a container. The component affected is the Zoom Video SDK UI Toolkit (Web), and the diagnosis comes from the "Common Issues" page in the Zoom plugin for Claude.